An IT administrator named Mei-Ling keeps a spreadsheet of what each add-on in her company's Claude setup can do. For a plugin the marketing team requested, she has logged the metric, workflow and conversation tools and needs the rest, especially anything that removes content.

The plugin is Orion by Gravity, listed in the Claude marketplace as an autonomous AI analyst. Its remaining tools, meaning the named operations it provides, start with three for artifacts:

```
list_artifacts
get_artifact
delete_artifact
```

Five more cover projects, the wiki, users, recommendations and the company:

```
list_projects
search_wiki
list_users
list_recommendations
get_company
```

The entry Mei-Ling flags is `delete_artifact`, the only tool in Orion's list whose name starts with `delete`.